**Reusing Linked billing refresh code for a login feature**

A team that already refreshes OAuth tokens for Linked billing might plan to apply the same logic when adding signing in with Claude (beta). That logic follows rules written solely for billing connections, so it shouldn't be assumed correct for sign-in tokens. What applies instead is the sign-in refresh rule set, under which, for instance, a replaced `refresh_token` stops working with no grace period.